The `comments` skill in the regulatory-legal plugin of Anthropic's claude-for-legal repository tells non-lawyers who need to find a lawyer that a professional regulator's referral service is "the fastest starting point". It names the body by jurisdiction: the state bar in the US; the SRA or Bar Standards Board in England & Wales; the Law Society in Scotland, Northern Ireland, Ireland, Canada or Australia; or the equivalent in the user's own jurisdiction.